**Recovering the outline of a handbook**

Sofia edits training material for a chain of climbing gyms and wants an outline of a long staff handbook stored as a PDF. Her workaround has been to paste the text into a file and mark the headings by hand, since pasting flattens everything into identical paragraphs.

The Claude API removes the need for that manual tagging, because Claude can understand a PDF's structure and formatting as well as its words. The condition is that Claude receives the PDF itself. A short Python script encodes the handbook in base64 and sends it as a document content block with the media type `"application/pdf"`, followed by a text block that describes the outline she wants.

```python
[
    {
        "type": "document",
        "source": {
            "type": "base64",
            "media_type": "application/pdf",
            "data": file_bytes,  # base64 string of the handbook
        },
    },
    {"type": "text", "text": "Outline how this handbook is organized"},
]
```